**Q: What IP range should our network team allowlist so Anthropic can reach the EFS bucket in Google Cloud?**

Write the rule around Anthropic's accounts, with no limit on source. For Enterprise Frontier Safeguards (EFS, in beta) customer-owned storage, a VPC Service Controls perimeter needs an ingress rule that lets Anthropic's accounts reach `storage.googleapis.com` from any source. Those are the seven `anthropic-efs-` service accounts at `@anthropic-storage-us.iam.gserviceaccount.com`: `ingest`, `read`, `maintenance`, `media-erasure`, `verify`, `transcripts` and `review`.

Two other controls need a look. If you use IP filtering, it must not reach Anthropic's accounts, and the same holds for any IAM deny policy. These checks belong to the organization policy review that comes before you create and test the bucket.